Zero data retention eligibility covers turning off thinking on Claude Platform. The applicable endpoint is `/v1/messages` with the `thinking` parameter, the Messages API call in which `thinking.type` is set to the value a model accepts, such as `"disabled"` for Claude Haiku 5.5. The status comes with one qualification: restrictions apply to Covered Models, so eligibility is not unconditional for every model.